**A large cache write after changing speed late in a Claude Code session**

A long Claude Code conversation can incur a one-time charge in which its whole history so far is written to the prompt cache again, at fast mode pricing. The reason is that the two speeds don't share cached content: whatever standard speed stored is unavailable to the faster one, and the reverse holds too. This charge comes the first time fast mode is turned on in a conversation. Turning it on when the session begins is the way to limit the cost.